Leaderboard state that lives in memory and on local disk calls for two precautions on a platform without a persistent disk: run exactly one instance, and save copies with the admin panel's Download backup button. The single instance comes from passing `--min-instances 1 --max-instances 1` to `gcloud run deploy agent-battle`, together with `--source .` and `--allow-unauthenticated`. Once the deploy prints its URL, `gcloud run services update` sets `PUBLIC_URL` to it. This is how the Agent Battle event server (anthropics/cwc-workshops) runs on Google Cloud Run, its hosting option B.